Priya maintains a Node service and has noticed that routine jobs in Claude Code crawl along one step at a time: Claude runs a shell command, reads the output, opens a file, reads it, makes an edit, and so on. That is the ordinary pattern, in which Claude asks for tool calls such as Bash, Read, or Edit directly and reads each result before deciding what to do next.

Code Mode, an experimental Claude Code feature, changes the pattern. Claude writes a piece of JavaScript that makes several tool calls in one step, and Claude Code runs that code in her session. It needs Claude Code v2.1.323 or later and Claude Opus 5.5, Sonnet 5.5, Haiku 5.5, Fable 5.2, or a later model. Priya tries it from her macOS terminal:

```bash
CLAUDE_CODE_EXPERIMENTAL_CODE_MODE=1 claude
```